Daniel builds software for a publishing house. He has an existing application and wants manuscripts to open for editing in ONLYOFFICE's editor, but he is unsure what settings the editor expects and what his own side has to implement.

The `doceditor` skill in the ONLYOFFICE Developer Tools plugin for Claude addresses those questions. It gives guidance on the ONLYOFFICE Document Editor's own API contract, for v8.2.0 and later. Three topics it covers line up with his work:

- embedding the editor via `DocsAPI.DocEditor`
- assembling the `config`/`document`/`editorConfig`/`events` payload
- implementing the `callbackUrl`

The payload topic answers his question about settings, and the `callbackUrl` is a piece he has to implement. Before relying on the guidance, Daniel confirms that his installation is v8.2.0 or newer, since that is the range the skill states.